A recruiter on a Team plan asks Claude, from the panel in his browser, to go through several job board pages. He expects to confirm each step, but Claude keeps moving from one action to the next and stops only occasionally. He suspects that something is misconfigured.

Nothing is broken. On his plan, the Claude in Chrome side panel runs as a Claude Cowork session, and the Cowork side panel defaults to "Automatically approve" mode. In that mode Claude works continuously and pauses only when an action needs the user's approval. The occasional stops are those approval moments.

The Cowork side panel, with this default, is what Pro, Max, Ultra, and Team plans get. Enterprise plans get it once an admin enables Cowork in the cloud and Claude in Chrome for the organization.